**Offering tools without requiring a call**

To make tools available while leaving Claude free to answer in plain text, a request needs the model, a token limit, the list of tool definitions, the user's message and a setting that hands the decision to Claude. Wrapped in a Python function, with `client = Anthropic()`, `MODEL_NAME = "claude-haiku-5-5"` and the `tools` list already defined, it reads:

```python
def analyze_tweet_sentiment(query):
    response = client.messages.create(
        model=MODEL_NAME,
        max_tokens=4096,
        tools=tools,
        tool_choice={"type": "auto"},
        messages=[{"role": "user", "content": query}],
    )
    print(response)
```

The deciding argument is `tool_choice={"type": "auto"}`, and the method is `client.messages.create` from the Anthropic Python SDK.